**We never arranged zero data retention with Anthropic. Are the "enable 30-day retention for a workspace" steps meant for us?**

Not if your Claude API organization has standard data retention. That setup already satisfies Covered Models, the group that requires 30-day retention unless an organization qualifies for zero data retention: Claude Opus 5.6, plus Claude Fable and Claude Mythos 5, 5.1 and 5.2.

The workspace steps are for organizations with a legacy zero data retention (Legacy ZDR) arrangement. Such an organization enables 30-day retention on one workspace and calls Covered Models from there, while its other workspaces keep Legacy ZDR. Inside the workspace that was switched, the setting covers requests to every model, not only Covered Models.